An engineering manager is reading about how health AI products get built and asks how a team can shape a coach's behavior before touching anyone's real records. For Wonda, the Claude-powered AI coach that Wondr Health built with the engineering firm Blank Metal, the team established the coach's behavior on synthetic data outside Wondr's systems. That choice had two effects. Real participant health information stayed out of the build, and the work surfaced the modernization that Wondr's environment would need for production. The use of synthetic data did not mean Wonda was a throwaway demo: Anthropic's case study says the architecture was designed for production from day one, not as a prototype.